Nothing has to be provisioned when the Claude Office add-in is pointed at an LLM gateway the organization already operates; the admin just needs the gateway's URL. That address goes into the add-in manifest under `gateway_url`. A second key, `gateway_api_format`, is added only if the gateway's API is something other than `/v1/messages`. In the setup wizard of the `claude-for-msft-365-install` plugin, this option for direct cloud setup is named the `gateway` path.